# Decision guide: choosing a block in `differentiation.json`

Anthropic's `k12-lesson-differentiation` skill builds a teacher plan and three tier documents from `differentiation.json`, where content is written as typed blocks. The skill tells Claude to choose a block by what the content is, not by how it should look.

**Does the content belong in a `callout`?** A callout takes one of four `kind` values.

- The single anchoring fact of the artifact, which is the target standard, gets `special`, typically once.
- Anything students do, such as an anchor task, an exit ticket prompt or a tier task shown in the plan, gets `student-task`.
- An aside the teacher reads but does not say aloud, like a conferring move or a watch-for, gets `teacher-note`.
- A reminder students read on the worksheet, like a hint card or key fact, gets `student-note`.

A sentence support that students write from is not a callout. It goes in as plain text near its task.

**Is it a numbered sequence?** Use `list` with `ordered: true`.

**Are there 2–4 parallel items of roughly equal length?** Use `cards`, but never for long or unbalanced items.

**Is it tabular?** Term/definition pairs go in a `table` without `headers`. Real tabular data with column labels goes in a `table` with `headers`.

**Do students need room to write?** Use `workspace`, with size `small`, `med` or `large`, or the grade-banded default.

**Is it a number line?** Use `number_line` with `min`, `max`, `ticks` and optional `marks`. Leaving out `ticks` gives 10 evenly spaced segments. Setting `ticks: 0` gives a bare line showing only the two end labels, for students to partition themselves.